`/analyze-bond-basis` analyzes bond futures basis, with CTD (cheapest-to-deliver) identification and the implied repo rate. It is one of the eight commands of the LSEG Financial Analytics Plugin in Anthropic's anthropics/financial-services repository. The plugin's `bond-futures-basis` skill covers four areas of domain knowledge: CTD mechanics, basis calculation, implied repo and delivery options.